An allowance that lets a Claude plugin version through despite its security scan can lapse without appearing in the compliance feed at that moment. If a newer completed scan replaces the allowed one, or the allowed scan drops off the record, the system logs the revocation only at the next administrator allow or revoke on the same version, which may be much later or may not happen. That case is labeled `superseded`. A revocation by an administrator is labeled `admin`, and an event granting the allowance carries `unspecified`. The labels are values of `revocation_reason` on `claude_plugin_security_scan_override_updated`.